`.github/scripts/check_workflow_hardening.py` holds the exemption tables for workflow hardening in the anthropics/claude-agent-sdk-typescript repository. When a job cannot meet the egress-firewall runner protection or the auto permission mode protection, it is added to the matching table along with the reason. The repository's CLAUDE.md is explicit about the limit on this: "Do not skip or weaken the check."